**Gateway policy in Claude Code: when it applies**

The gateway policy is the set of managed settings that a Claude apps gateway selects for a developer's identity provider group. In sessions signed in through `/login`, the Claude Code CLI applies it at the managed settings tier when it starts. After that, the CLI polls hourly and applies changes on each poll. Some changes are excluded from this and apply only at the next launch.